**Q: Aren't `.withResponse()` and `.asResponse()` just two names for the same thing? I've been swapping them freely in our Anthropic TypeScript SDK code.**

They aren't aliases. Both give you the raw `fetch()` `Response` behind a Claude API call, but they treat the body differently.

`.asResponse()` resolves as soon as the headers of a successful response arrive. It leaves the body unread, so parsing or streaming it is your job.

`.withResponse()` reads and parses the body first, then resolves with the parsed `data` and the raw `response` together.

One exception applies to `.withResponse()`. For a request with `stream: true` or a file download, it doesn't consume the body. In those cases `data` is the stream or the `Response`, still unread, and your code reads it afterward.